API version `2026-10-21` is the version that the latest Anthropic SDK sends by default, and that default also applies when the SDK calls Claude through Amazon Bedrock. Not every model accepts it there. On Bedrock's `bedrock-runtime` endpoint, the Claude models numbered 4.6 or lower don't support `2026-10-21`, so a request to one of them that carries this version can return a 400 error.